Show notes for a podcast network are drafted by an agent, and the producer's editor prints each step as it happens. One afternoon the office Wi-Fi blinks for half a minute. The editor reconnects without complaint, yet the log jumps from the intro straight to the sponsor list.

The gap comes from how Claude Managed Agents delivers session events. The stream uses server-sent events (SSE), and SSE has no replay. In the TypeScript SDK, calling `client.beta.sessions.events.stream(session.id)` again after a dropped connection re-opens the stream from "now". Every event emitted during the outage is missed, and nothing signals the loss.

Recovery needs the stored history. On reconnect, open the stream, fetch the full event history with `client.beta.sessions.events.list(session.id)` before consuming any live events, and dedupe on event ID as the live stream catches up.